# Three core features of advanced MCP servers

A server built on the Model Context Protocol (MCP) becomes more powerful when it uses three features: sampling, progress notifications, and roots. Each addresses a different practical problem.

**Sampling** concerns who makes a language model call. With sampling, the MCP server requests the call through the client that is connected to it. The cost of using AI, and the complexity of doing so, move from the server to the client.

**Progress notifications** concern what a user sees while waiting. When an operation runs for a long time, an MCP server can supply real-time feedback by using context objects, logging callbacks, and progress reporting. The result is a better user experience.

**Roots** concern files. A root grants an MCP server access to a specific directory. Roots set security boundaries around file access, so that it is handled safely, and they also make file discovery user-friendly.

## Where these features are taught

Claude Academy covers all three in "Model Context Protocol: Advanced topics", a course that goes past MCP basics to sampling, notifications, and roots and includes interactive walkthroughs of each protocol flow. They make up the section titled "Core MCP features". The other two sections are "Transports and communication" and "Assessment and next steps". Taken as a whole, the course treats the technical implementation of MCP servers and clients, starting from basic message passing and extending to production deployment strategies.